First check whether the integration is affected, then list the history edits, then see which conversations lose `thinking` blocks, then replace the edits, and finally summarize the results. That progression is how Claude Code handles code that changes the `system` prompt, `tools`, or earlier messages between Claude Messages API requests. The five steps are named Scope, Find, Measure, Fix, and Report, in that order, and they make up the `/claude-api preserved-thinking-migration` subcommand of the `claude-api` skill.